A developer experience director has to justify spending on automated docs help, and her finance partner asks what users and staff gain. Anthropic's case study of Mintlify, a developer documentation platform, supplies customer-side numbers. At one Mintlify enterprise customer, developer satisfaction scores rose from 3.8 to 4.6 out of 5 after implementing the Claude-based documentation assistant, and developers particularly appreciated instant answers during off-hours. Mintlify customers reported saving 8-12 hours per week on documentation maintenance. For customers with thousands of API developers, the case study said the assistant translated to hundreds of support hours saved monthly. Each figure has its own scope, which she should keep: the satisfaction score comes from a single enterprise customer, the weekly hours are customer-reported, and the monthly support hours apply to customers with thousands of API developers.